Anthropic's webinar "Building Agents with Claude Opus 4.8: Live Demos with Letta and Browserbase" addresses two audiences. One is people who are evaluating Claude for their product, and the other is people who are already building on it. Anthropic says the on-demand session offers practical insights from the Letta and Browserbase teams in either case.